**The planning half authenticates and the applying half doesn't. Same job, same token!** This is `terraform apply` on GitHub Actions with the Anthropic provider, set up through the federation environment variables. How can a token be good and then bad?

It has been used up. By default, the Claude API accepts a GitHub Actions identity token only one time, and `terraform apply` connects twice: once to plan and once to apply. With the federation environment variables, the second connection fails. Switch to a federation profile, a JSON file that names your rule, service account, organization, and token file. A profile saves the access token, which is what the second connection needs. Store the file as `configs/<name>.json` in the configuration directory, then set `ANTHROPIC_PROFILE` to `<name>` in the job.